**The webhook `cursor` as a watermark in MCP Events**

The `cursor` field in a webhook body, as SEP-3415 (MCP Events Extension, 2026-10-05) defines it, is a safe-to-persist watermark. It does not mark the position of the event that carries it. It marks a position such that every event at or before it was either acknowledged by the endpoint or abandoned by the MCP server. The client persists each cursor that it receives, and the latest one received is always safe to supply when it refreshes the subscription, even if deliveries arrived out of order.